**`strict` tool definition in the Python SDK**

`"strict": True` is a top-level key in a Claude API tool definition, beside `name` and `input_schema`. It makes the tool's inputs follow the schema when the stop reason is `tool_use`. This Python example passes a strict `search_flights` tool to `client.messages.create`, requiring `destination` and `departure_date`:

```python
from anthropic import Anthropic

client = Anthropic()
response = client.messages.create(
    model="claude-opus-5-6",
    max_tokens=1024,
    messages=[
        {"role": "user", "content": "Search for flights to Tokyo departing June 1, 2026"}
    ],
    tools=[
        {
            "name": "search_flights",
            "strict": True,
            "input_schema": {
                "type": "object",
                "properties": {
                    "destination": {"type": "string"},
                    "departure_date": {"type": "string", "format": "date"},
                    "passengers": {
                        "type": "integer",
                        "enum": [1, 2, 3, 4, 5, 6, 7, 8, 9, 10],
                    },
                },
                "required": ["destination", "departure_date"],
                "additionalProperties": False,
            },
        }
    ],
)
print(response)
```